Someone with several Gmail and Outlook accounts can manage them from Claude, and can also set up workflows that run across Gmail, Outlook and Google Calendar. Both abilities are described on a Claude marketplace page, which calls the workflows "powerful" in its own words. The plugin that provides them is Superhuman Mail.